# Troubleshooting: `commands path not found` in a Claude Code plugin

**Symptom.** You are developing a Claude Code plugin and part of it is missing. In the session you run `/plugin`, open the **Errors** tab, and read a message of this form:

```
<component> path not found: <path>
```

One instance of it is `commands path not found`.

**Where the message comes from.** The `/plugin` manager splits its report across tabs. **Errors** records what Claude Code couldn't load and why. **Installed** lists your plugin, and opening the plugin's details there shows which components Claude Code did find. Reading the two tabs together separates what loaded from what failed.

**Cause.** The manifest, the plugin's `.claude-plugin/plugin.json` file, contains a component path that points at nothing. Entries such as `commands`, `skills`, `agents` and `hooks` can each produce the error, and the start of the message names the component at fault.

**Fix.**

1. Compare the path in the message with what is on disk.
2. Correct the path in the manifest if it is wrong, or create the directory if the path is right and the directory was never made.
3. Run `/reload-plugins` in the session so that Claude Code applies the edit. The command answers with one `Reloaded:` line that carries counts.

**Confirm.** Return to `/plugin` and check the plugin's details on **Installed** for the component that was missing. When the missing piece was a skill, you can also type its command, which has the form `/plugin-name:skill`.